**Runbook review: deleting a user profile with a linked workspace**

A platform team on the Claude API drafted this runbook for deleting the user profile of an Enterprise Frontier Safeguards (EFS) customer who holds their own bucket:

1. Archive the linked workspace to cut off requests.
2. Send the delete request.
3. Download remaining files.
4. Ask the customer to answer open Safety Cases.

**Step 1 is too early.** Archiving is irreversible, and although it stops requests, it doesn't always stop them at once. Begin by stopping every request that carries the user profile ID.

**Step 2 will be refused.** The API won't delete the profile while any linked workspace remains unarchived, so the runbook has to cover all of them. Because a bucket was attached, the delete is also refused until 3 hours have passed.

**Step 3 can't be done at that point.** An archived workspace keeps its files and message batch results, but you can no longer download or delete them. Handle both jobs before archiving.

**Step 4 may go unread.** Archiving detaches the workspace's bucket, and Anthropic might not read a Safety Case response after that. The customer responds first, and you wait for the cases to close.

**Corrected order:**

1. Stop requests that carry the user profile ID, have the customer respond to open Safety Cases, and wait until they close.
2. Download the files and results you need, and delete those you must erase.
3. Archive each linked workspace.
4. Wait 3 hours if a bucket was attached.
5. Send the delete request.